**Does adding `speed` to a Claude API request change what I pay per token? I thought only the model decided the rate.**

The model isn't the only factor. On the Claude API, `speed` is a price modifier, a request parameter that moves billing to a premium above the standard rate. `inference_geo` is another. Don't treat those two as the complete list, because other parameters can carry a premium as well. When you profile cost from code, go through what each request sets and note any parameter billed above standard. Anthropic's Pricing page has the actual rates, so look them up there before putting a dollar figure on those requests. Your token counts won't reveal the premium.